# Worked example: reviewing a month of running in Claude for Android

Dana is a runner in the US with a Max plan and a phone on Android 14. That meets the conditions for the health features in Claude for Android, which are in beta on Pro, Max, and Ultra plans only, need Android 14 or later, and are limited to US users. Her fitness app is linked to Health Connect, Android's centralized platform for health and fitness data.

She types, "Help me understand my workout patterns over the past month." Claude has no health access yet, so it requests it through Health Connect, and Dana picks the data types to share. Her question touches three readable groups. Workouts cover type, duration, distance, heart rate data, and calories burned. Activity metrics cover steps, distance, floors climbed, active calories, and exercise duration. Vitals cover heart rate, resting heart rate, heart rate variability, blood pressure, respiratory rate, and blood oxygen.

Claude analyzes what she shared and can present it as native Android charts inside the conversation. A bar chart suits comparing her activity from week to week. A line chart suits a trend over time, such as pace, heart rate, or weight. A progress indicator suits a goal or milestone. Tapping a chart element brings up more detail on that data point.

Dana has not changed the memory default, so Claude doesn't save this health information to memory. Had she turned on **Include sensitive topics in memory**, Claude might remember health-related context from the conversation.

For the question of whether a heart rate reading is cause for concern, she consults a licensed professional, since Claude is not a medical device and cannot provide medical guidance.